**Desktop automation agent, older Claude model, misreads what's on screen now and then. Which models handle screenshots better?**

Look at Claude Opus 4.5 and Claude Opus 4.6. Their vision capabilities improved over previous Claude models, and that improvement carries into computer use, the setup where Claude operates an interface by looking at screenshots. These two models interpret screenshots and UI elements, such as the buttons and fields in your application, more reliably than previous Claude models did. It is the same vision upgrade that makes them stronger at image processing and data extraction, particularly with multiple images in context. The claim is a comparison with earlier Claude models, so it means greater reliability and not error-free reading.